An organization on Claude Enterprise that wants one view of how its security settings are configured can get it from a single page. That page covers the settings for chat, Cowork, and Claude Code. Anthropic calls the feature Security Center, and the company's entry in the Claude changelog, titled "Security Center is now generally available", announced its general availability on Claude Enterprise.